Every time its listening loop exits, a job-board's résumé-formatting feature marks the task "complete" and emails the candidate. A few candidates have received emails about unfinished documents, because those runs had stopped at their spending cap.

Two different situations share one exit in Claude Managed Agents, the hosted service where each agent run is a session. When a `session.status_idle` event has a `stop_reason` other than `requires_action`, that reason is either terminal or `budget_reached`. The client breaks out of its event loop in both cases. They differ in what follows: `budget_reached` is not terminal, and such a session resumes if its budget is changed or removed, though by no other means.

The job board keeps the same break condition but saves the `stop_reason` on the way out. A value of `budget_reached` puts the task in a "paused" state and holds back the completion email.